Adaeze's bakery bought a web address years ago and never used it. She also has a shorter name in mind and would like to know whether it is taken before she decides which one to put on her new site.

The WeInc connector, which makes and publishes websites from a Claude chat, handles both questions about domains, meaning the names people type to reach a site. Adaeze can ask whether a name is free and what it costs a year. She can also connect the domain she already owns: Claude gives her the one setting to change at the place where she bought it, and checks when her site is live there.

Nothing is bought in the chat, so asking about the shorter name does not purchase it.